**Why is the conversation history missing from Inference hooks tool call frames?**

*I'm new to this. My security server got a `tool_call` request with just one message. Is that a bug?*

That is expected. In Inference hooks (Claude Enterprise only), a tool call frame lists the tool calls Claude just produced, and its `messages` array contains only Claude's latest `assistant` message. That message has any `text` blocks plus a `tool_use` block for each listed call, ordered as the model generated them. The earlier conversation already reached you in the prompt frame sent before that model call, so it isn't repeated.

Take the final entry, not the first, since the protocol may later put earlier messages ahead of it. In Python, with `frame` as the parsed JSON body:

```python
latest = frame["messages"][-1]
```